**Rewriting a "Be brief." beta system instruction for the Claude API Go SDK v2**

A short beta system instruction built with the text block helper needs a different argument after moving from Go SDK v1 to v2:

```go
// Before: block passed to NewBetaSystemMessage
anthropic.NewBetaTextBlock("Be brief.")

// After
anthropic.BetaSystemMessageParamContentUnion{OfText: &anthropic.BetaTextBlockParam{Text: "Be brief."}}
```

Beta system messages now have a block type of their own that holds `text`, `tool_addition`, and `tool_removal` blocks. Both `NewBetaSystemMessage` and the slice in `BetaSystemMessageParam.Content` use it, under the name `BetaSystemMessageParamContentUnion`.